**Glossary: five terms for Claude prompt caching**

In the Claude Messages API, prompt caching lets a request resume from a prompt prefix that an earlier request stored. These five terms describe how it works.

*Cache breakpoint.* The content block that carries `cache_control`. Claude writes a cache entry only at this position. It therefore belongs on the final block that is the same in every request, which is the end of the static prefix.

*Prefix hash.* The value that must match between requests for the prefix to be reused. If the breakpoint block holds a timestamp, per-request context or the incoming message, that block differs each time and the hash never matches.

*Exact matching.* The condition for a hit. Every piece of text and every image, from the start of the prompt through the marked block itself, has to be 100 percent identical. The order of keys inside `tool_use` content blocks is part of the comparison. Some languages, Swift and Go among them, randomize key order during JSON conversion, and that alone can break a cache.

*Lookback.* The search for a usable entry earlier in the prompt. It finds only entries that previous requests wrote at their own breakpoints. Unchanging content that merely sits ahead of a breakpoint is not discovered by it.

*TTL (cache lifetime).* How long an entry stays available. The default is 5 minutes. A one-hour lifetime is requested with a `ttl` key:

```json
"cache_control": {
  "type": "ephemeral",
  "ttl": "1h"
}
```

The longer duration carries an additional cost, and every platform that supports prompt caching offers it.